Before starting work each morning, a security researcher named Ingrid wants a quick way to confirm which level of access she has in Claude Code for the model she is about to use. A teammate sees a label at launch, but Ingrid sees none.

Claude Code 2.1.332 added the user's Cyber Verification Program access tier to the startup header, where it appears beside the model name. Two conditions must both hold for it to show. The tier has to apply to that model, and the user has to be signed in with a claude.ai account.

That gives Ingrid a short list to check. She confirms that she is running 2.1.332 or later, that she signed in with her claude.ai account, and that her tier applies to the model named in the header.